**Gateway-managed Claude Code: default state**

**Gateway-managed Claude Code** is a switch in the Enterprise Admin Console that an admin should check before developers sign in to Claude Code in the terminal. The console doesn't always show it, and if it isn't shown, it's off. In a setup with an identity provider, the switch changes nothing in a terminal, whichever position it's in.